**`permission_policy` under custom and MCP tools**

`permission_policy` has one shape in three places of the `anthropic_beta_agent` data source: under `tools.custom`, under `tools.mcp_toolset.configs` and under `tools.mcp_toolset.default_config`. The data source reads a Claude Managed Agents agent and is part of the Anthropic Terraform provider (public beta). In each place, the policy offers these read-only nested attributes:

```
permission_policy
  always_allow  (Attributes)
  always_ask    (Attributes)
  auto          (Attributes)
```

The nested schemas for `always_allow`, `always_ask` and `auto` list no fields of their own.